An internal tools team at a game publisher posts a chat message whenever a security setting changes for one of its studios. Each studio is a linked organization under the publisher's parent organization.

With a key for one studio, the Compliance API Activity Feed supplies copies of four setting changes: `org_sso_toggled`, `org_domain_sso_enforcement_updated`, `org_connector_domain_guard_updated`, and `org_compliance_api_settings_updated`. A copy is an extra entry for a linked organization, and each organization covered by the setting gets one. When someone made the change from a particular studio's settings page, that studio holds the original activity and no copy.

The team should not expect other setting types to be copied. The only other copied types are `sso_login_succeeded`, `magic_link_login_succeeded`, `social_login_succeeded`, `user_logged_out`, `sso_login_failed`, and `magic_link_login_failed`.